The interval fund question used in the CAIS onboarding example of Anthropic's Claude for Financial Advisors plugin, "What is an interval fund, and how do its repurchase windows work?", names no household. It therefore carries no identity request, a matter covered under "The questions" in the plugin's `ask-caisey.md`. The rules tell Claude to ask CAISey, CAIS's assistant, this question once and nothing after it. The follow-up topics that CAISey offers are not asked.